**`auto` on models that reject forced tool use**

`auto` is the `tool_choice` type to use where forcing a call returns a 400 error, namely on Claude Fable 5.2 and 5.1, Claude Mythos 5.2 and 5.1, Claude Opus 5.6 and 5.5, and Claude Sonnet 5.6 and 5.5. Every model accepts it, and Claude can think or explain before calling. Pair it with one of three techniques. Ask for a tool in a `user` message when a specific call is wanted, knowing that Claude might skip it. Use strict tool use for inputs that match the schema. Use structured outputs for a fixed JSON response.